`claude_artifact_connector_share_revoked` in the Claude Compliance API does not cover every way that a Live sharing connector (MCP server) share on an artifact can end. A share can stop working, for a time or for good, with no such record. Examples: the artifact is deleted (see `claude_published_artifact_deleted`), the member removes the connector, the member's account is removed, the sharing member has not opened the artifact for a long time, the sharing member no longer has direct access to it, or an administrator turns Live sharing off.